**Q: My first run of the Sentry triage Managed Agents quickstart died with `mcp_authentication_failed_error`. Our Sentry organization enforces SSO, and I suspect that's the cause. Am I on the right track?**

Yes. According to the quickstart's `CLAUDE.md` in anthropics/claude-quickstarts, that error on the first run means the Sentry organization is rejecting the user-bound MCP OAuth token, because of SSO (single sign-on) enforcement or a similar policy. Two other symptoms carry the same meaning: a credential validation result of `invalid` during setup, and 403s inside tool results. The limitation is not specific to any one organization. The quickstart's README covers it under "Known limitations", which points to a `sentry-cli` alternative.